Claude Mythos models get adaptive thinking, Claude's per-request choice of whether and how long to reason, on different terms by platform. The Claude API lists Claude Mythos 5.2, 5.1 and 5 plus Claude Mythos Preview. Claude Models on Google Cloud (Anthropic managed) lists Mythos 5.2, 5.1 and 5. Amazon Bedrock lists Mythos 5.1 and 5, whereas Amazon Bedrock (bedrock-runtime) lists Mythos 5.2 and 5.1. Claude Platform on AWS lists no Mythos model.